**I built a plugin for my team and want it listed. I figured I'd open a pull request against anthropics/knowledge-work-plugins and add it to marketplace.json, since that's the master list of Claude plugins. Right?**

No, on both counts. The anthropics/knowledge-work-plugins repository hosts only Anthropic's own plugins, and its `.claude-plugin/marketplace.json` file is not the list of all Claude plugins. Pull requests to that repository are not actively maintained either. To publish your plugin, submit it at claude.ai/directory/manage. If you want to look for plugins, the place to find them is claude.ai/plugins.